An inventory script that Priya wrote for her university's IT office discards any Claude project record whose ID fails to start with `claude_proj_`. A colleague notices that some projects are missing from the report, and the dropped records all begin with `chan_`.

The cause is the way her script reads identifiers from the Claude Compliance API. The `id` returned by "Get project details" (`GET /v1/compliance/apps/projects/{project_id}`) is opaque, meaning that its inner structure is nothing to build logic on. More than one prefix is in use, including `claude_proj_` and `chan_`. Priya should remove the prefix check and compare identifiers as whole strings. Where she wants to know what kind of project a record describes, the field to read is the boolean `is_coordinated`: true means its conversations are remote sessions, and false means they are chats.